A large catalog of tools calls for a way for Claude to find the relevant ones dynamically and load them when they are needed. The Claude API gained that ability in beta on November 24, 2025, and the beta header requirement was lifted on February 17, 2026. On-demand discovery and loading of this kind is provided by the tool search tool.